A team lead named Marcus worries that if his reports get AI help drafting their annual self-assessments, the exercise will become hollow. He asks whether anyone has described what actually changes.

Jackie Vullinghs, Partner at the venture capital firm Airtree, gave Anthropic one firm's account. Airtree uses Claude Cowork, which brings agentic capabilities to non-technical knowledge work, to help staff write self-reviews through a detailed prompt created by its Head of People. Cowork draws on goals, metrics, one-on-ones and the performance framework kept in Notion to form a view of wins and areas for improvement. Vullinghs summed up the outcome this way: "The result: we spend more time on reflection and better feedback conversations, not on the writing itself." That is Airtree's own report of where the time went: away from drafting and toward thinking and talking.